Charts, graphs and tables in an equity research initiation report should be numbered the strict way that professional equity research numbers them. That requirement, flagged as critical and applied to all three kinds of visual, is set by the Equity Research Initiation Report Template. Anthropic ships it as `assets/report-template.md` within the initiating-coverage skill, part of the equity-research vertical plugin in the anthropics/financial-services repository on GitHub.